Release is two days away for a freelance contractor who built a Unity training simulator with Zoom video. Some of his method names came from notes he took months ago, and he wonders whether they can still be trusted.

The Video SDK Unity runbook in the partner-built Zoom plugin (in Anthropic's knowledge-work-plugins repository) tells him to check. It warns that SDK and API names can drift by version, so current names should be validated against the docs or raw docs before release. It lists two official pages:

- https://developers.zoom.us/docs/video-sdk/unity/
- https://marketplacefront.zoom.us/sdk/custom/unity/index.html

It also lists raw docs kept in the repo:

- `tools/zoom-crawler/raw-docs/developers.zoom.us/docs/video-sdk/unity/`
- `tools/zoom-crawler/raw-docs/marketplacefront.zoom.us/sdk/video-sdk/unity/`

He compares each name in his project against these before shipping.